A biotech company's tools administrator wants one line per place where each skill gets used, but her parser finds no field naming the surface.

In the Claude API's Get Skill Usage endpoint (Claude Enterprise plan, API key with the `read:analytics` scope), `product` is present only when the request grouped by `product`:

```bash
curl -g "https://api.anthropic.com/v1/organizations/analytics/skills?date=2026-09-14&group_by[]=product" \
    -H 'anthropic-version: 2026-10-21' \
    -H "Authorization: Bearer $ANTHROPIC_API_KEY"
```

Each row then names the product that produced its activity, using the canonical Cost & Usage product names: `chat`, `claude_code`, `cowork`, `office_agent` or `chat_cowork_unified` (Chat and Cowork unified, meaning Cowork's features inside claude.ai chat). Excel, Outlook, PowerPoint and Word don't appear as product values. For an `office_agent` row, she reads the per-surface breakdown in its `office_metrics` object.